Marking three `tool_result` blocks from the same batch action (several computer use calls in one turn) spends three of the four allowed breakpoints while giving the effect of just one. A better layout marks only the final `tool_result` of a turn, on up to three of the latest turns, and advances those marks with every new turn. The remaining slot stays fixed after the system prompt and tool definitions. Placing `cache_control` this way keeps Claude API prompt caching effective in a computer use agent loop.